**Decision guide: how to share a Claude Code skill, and what to check first**

Claude Code skills (`SKILL.md` instruction files) can be distributed at three scopes. The audience decides which one fits.

| Audience | Scope | What you do |
|---|---|---|
| People working in one repository | Project skill | Commit `.claude/skills/` to version control |
| People who install your plugin | Plugin | Create a `skills/` directory in the plugin |
| A whole organization | Managed | Deploy through managed settings |

**Does the frontmatter parse?** For project skills, run `claude plugin validate .claude/skills` before committing. For personal skills, the equivalent is `claude plugin validate ~/.claude/skills`. The command finds `SKILL.md` files with frontmatter that doesn't parse, and this use requires Claude Code v2.1.233 or later.

**Does it trigger on the right prompts?** A skill that ships in a plugin can be measured instead of spot-checked. Write an eval case with a `tool_used: Skill` grader, then run `claude plugin eval` after each change to the description. The result shows how often the skill triggers across realistic prompts.

**Should Claude choose it on its own?** If Claude uses the skill when you don't want it, make the description more specific. If only manual invocation is wanted, add this frontmatter field:

```yaml
disable-model-invocation: true
```